**Questions and answers on the Bio-Research plugin's connectors**

*What is the Bio-Research plugin?*
It is a plugin for life science researchers in the `bio-research` folder of Anthropic's anthropics/knowledge-work-plugins GitHub repository. It connects to research tools and databases through MCP servers, which its CONNECTORS.md sorts into categories. Each category has a placeholder, written with a leading `~~`, that plugin files use for the connected tool.

*How many connector categories does it define?*
There are nine: literature, scientific illustration, clinical trials, chemical database, drug targets, data repository, journal access, AI research and lab platform.

*Which servers cover literature?*
PubMed, bioRxiv and Consensus are all included under `~~literature`. Google Scholar and Semantic Scholar are named as other options.

*Which server handles clinical trials?*
ClinicalTrials.gov is the included server for `~~clinical trials`. One alternative is named, the EU Clinical Trials Register.

*What stands behind `~~drug targets`?*
The plugin includes Open Targets for that placeholder, and UniProt and STRING are its other options.

*Where do BioRender and Owkin fit?*
BioRender is the included server for scientific illustration (`~~scientific illustration`), and Owkin is the included server for AI research (`~~AI research`). Neither category has any other options listed.

*Is Consensus an alternative or an included server?*
Consensus is included. Among the literature tools, only Google Scholar and Semantic Scholar belong to the other options.